A `user.define_outcome` event comes back to you after it is sent. In Claude Managed Agents (beta), where this event sets a rubric-graded goal for a session, it is echoed on the session's event stream. The echoed copy includes two values that the client did not supply: `outcome_id` and `processed_at`, both assigned by the server.